"How will it know the trail reports are there?" asks a developer who has just given a hiking-guide agent its first persistent notes. Her plan is to prepend the folder location and a summary to every opening user message.

Claude Managed Agents already does that job. For each memory store (beta; a collection of text documents mounted in the session's sandbox) attached to a session, a short description of the mount is added to the agent's system prompt automatically. It covers five things: the display name, the mount path, the access mode, the store's `description`, and any `instructions` supplied when attaching it.

Her effort is better spent on those inputs: a `description` saying what the store contains, and optional session-specific `instructions` of up to 4,096 characters. The agent toolset must be enabled so the agent can open the files. On Amazon Bedrock the agent uses service-run memory tools, not a mounted directory.